Reviewers at a parking-payments company only look at code that arrives as a pull request. Their agent fixes flaky tests in a mounted repository, and afterward an engineer opens GitHub by hand to turn each branch into a review request.

In Claude Managed Agents, the agent can take that last step once it has GitHub MCP server access alongside the `github_repository` resource. The resource covers files and git only, while the MCP server adds GitHub tools the agent can call. The workflow has three steps:

1. The agent edits files in the mounted repository.
2. It pushes a branch with `git` through the `bash` tool.
3. It opens the pull request with the MCP `create_pull_request` tool.

The push is authenticated by the resource's `authorization_token` via Anthropic's git proxy. The MCP call is authenticated by the credential in the vault attached to the session.